A developer adding Zoom video to a web page can either place the whole interface in a single container or assemble it from separate UI pieces. The Zoom Video SDK UI Toolkit supports both approaches. In the ui-toolkit skill, part of the partner-built Zoom plugin for Claude in Anthropic's knowledge-work-plugins repository, the single-container approach is called Composite, and the piece-by-piece approach is called Components.